A null name and email on the approver of a spend limit increase request do not prove that the account was deleted. The Claude API (beta) returns null `name` and `email_address` for a user whose account is either unavailable or deleted, and only the deleted case sets `deleted` to true. The approver or denier may also be no person at all but a scoped Admin API key that acts for the organization. Both kinds of actor appear in the request's `resolved_by` field.